# How to install from a private registry in a Claude Code setup script

A setup script is the Bash script that a Claude Code cloud environment runs when a new cloud session starts, before Claude Code launches. Cloud sessions are available on Pro, Max, Ultra, and Team plans, and to Enterprise users whose seat includes Claude Code. These steps cover a script command that needs an API key or token.

1. Add a network secret, meaning a key or token saved in the environment for a particular host. Save it for the host that the command calls.
2. Put `with-network-secrets` in front of the command. HTTPS requests to that host receive the secret if the command honors `HTTPS_PROXY`, which `npm` and `curl` both do. Certain hosts never get a secret, and `registry.npmjs.org` is one of them.
3. Test that `with-network-secrets` exists before calling it, because some sessions start without it.

```bash
#!/bin/bash
if command -v with-network-secrets; then
  with-network-secrets npm install -g @example/cli --registry https://npm.example.com
fi
```

Here the install uses the secret saved for `npm.example.com`. If the check failed and nothing was installed, ask Claude to try the install command inside the session, leaving off `with-network-secrets`.

**Warning:** the prefixed command and every program it starts, including a package's install scripts, can make requests with any network secret in the environment and with the session's GitHub access.

**Startup cost:** normally the script runs for the first session in an environment, Anthropic snapshots the filesystem if setup finished within roughly five minutes, and later sessions skip the script. That caching is automatic. A script containing `with-network-secrets`, however, can run again in each new session, so new sessions can take longer to start.